Picking a Claude model raises two separate questions for an agent that saves notes between sessions. First, can this model use saved files at all? It can, because all models on the Messages API are supported. Second, does zero data retention hold without restriction? That depends on the model: the feature is eligible for zero data retention, yet Covered Models face restrictions. Both answers describe the memory tool on Claude Platform.